After a vendor review, a general counsel moves patent work to a different outside firm. In the same month the company registers its main mark in another country. He wants the IP assistant to know both facts.

With the ip-legal plugin from Anthropic's claude-for-legal repository, he runs `/ip-legal:customize`, which lists the sections of his practice profile with their current values. The firm change goes in the People section, which covers IP counsel, outside firms by IP type, the enforcement escalation chain and the invention committee. The new registration goes in the Portfolio section, which covers patent families, trademark classes, key marks, countries of registration and watch services.

For each edit, the skill tells Claude to show the current value, ask for the new one, explain what changes downstream, confirm, and then write it to the config.